The Claude Enterprise IP allowlist (beta) has a defined set of covered apps and a few gaps.

**Covered:** Claude in a browser, the desktop apps, the mobile apps, Claude Code with Claude account sign-in, Claude in Chrome, the Office add-ins, Cowork, and Remote Tools. Connectors and artifacts in these apps are included.

**Not covered:** Claude Design, Claude in Slack, Claude Academy, and artifacts that a user shared outside the organization.